**Triage before diagnosis: the Zoom Apps SDK forum checklist**

The Zoom plugin for Claude, a partner-built plugin in the anthropics/knowledge-work-plugins repository on GitHub, helps plan, build and debug Zoom integrations. Its Zoom Apps SDK skill contains a troubleshooting file titled "Forum-Derived Top Questions (Zoom Apps)", which is a checklist of the questions that come up most often on forums about the Zoom Apps SDK.

Before any specific symptom, the checklist places three "Fast Routing Questions", marked to be asked first. The first concerns the running context, meaning where the app is running: `inMeeting`, `inMainClient`, `inWebinar`, `inImmersive` and so on. The second concerns how the SDK is loaded, either through an NPM import or from the CDN, which exposes it as `window.zoomSdk`. The third concerns the app's Marketplace configuration, which covers the domain allowlist, the scopes and the required capabilities.

The first symptom in the checklist is the complaint "App won't load / blank panel". Three causes are given as the most common ones. The app's domain may be missing from the Marketplace allowlist. The developer may be trying to run the app in a normal browser, which needs preview/demo mode. Or the app may be affected by blocked mixed content or by missing HTTPS in the dev tunnel.

The routing questions and the causes overlap. The domain allowlist is one of the items in the Marketplace question, so a person who asks the routing questions first has already looked at the first of the three common causes of a blank panel by the time the symptom is examined.